A newsroom tool written in Rust checks drafts against a long house style guide that it sends to Claude as the system prompt. Editors submit drafts with gaps of thirty or forty minutes, so the developer wants the stored copy of the guide to last an hour.

Prompt caching on the Claude API offers a 1-hour TTL (time to live, the lifetime of a cache entry). In the beta Rust SDK, she asks for it by passing `CacheControlEphemeral::new().ttl(CacheControlEphemeralTtl::OneHour)` as the cache control, in the spot where `CacheControl::ephemeral()` would otherwise go. Here `style_guide` holds the text, `TextBlockParam` is the text block type for requests, and `client` and `params` are her SDK client and request params:

```rust
let system = TextBlockParam::new(style_guide).cache_control(
    CacheControlEphemeral::new().ttl(CacheControlEphemeralTtl::OneHour),
);
let message = client.messages().create(params.system([system])).await?;
```